**Isn't "self-evaluating" in Claude Managed Agents just the agent rereading its own conversation and approving its work?**

No. When you define an outcome (a beta feature that states the target result and how to measure it), the evaluation is done by a grader that the harness provisions automatically. That grader works in a separate context window and does not share the main agent's. The separation exists so that the agent's implementation choices don't influence the judgment.

Suppose the agent builds a financial model in a spreadsheet. The grader evaluates that artifact against your rubric, the markdown document of scoring criteria, from its own context. Its feedback then goes back to the main agent for the next iteration.